**Decision Guide: De-Risk, Reframe or Walk Away**

After a scientist's assumptions have been listed and scored, the Risk Assessment and Assumption Analysis skill (Skill 2 of scientific-problem-selection in Anthropic's Bio-Research plugin) reaches Phase 8, the Revised Project Plan. Claude is instructed to help create that plan, and three options are available.

**First, which mitigations apply?** On the skill's 1-5 scale, levels 4 and 5 mark high-risk assumptions. Five strategies address them: moving high-risk tests earlier, testing multiple candidates, reframing the question, changing the biological system and adding complementary approaches.

**Can the present plan be made safer? Option A, de-risk the current plan.** Experiments are reordered so that high-risk assumptions are tested early, complementary approaches are added, and multiple-candidate strategies are designed. A multiple-candidate strategy tests several candidates in parallel to improve the likelihood of success. A lab might test 10 kinases as a panel where it had planned on one, build and test a library where it had planned a single engineered organism, or pursue 3 related therapeutic targets in place of one.

**Does the project itself need a different shape? Option B, reframe the project.** The scope is adjusted while impact is maintained, the biological system is changed, or the technical approach is modified.

**Do too many unlikely things have to come true? Option C, pick a different project.** The skill holds that the honest answer is sometimes "This has too many miracles." It treats that verdict as valuable to know before years have been invested. Among its red flags, "The Multiple Miracles" means more than 2-3 assumptions at risk level 4-5.